**How to turn on usage credits and cap what you spend in Claude**

Usage credits let Pro, Max, and Ultra subscribers keep using Claude at standard API rates after the plan's included limits are used up. Set them up as follows.

1. Open Settings > Usage in your Claude account.
2. Find the Usage credits section and click the toggle to enable the feature.
3. Add a payment method if your account doesn't have one configured.
4. Configure your spending preferences.
5. Click "Adjust limit" to choose a monthly spend limit, which is the most you are willing to spend on credits each month. If you want no spending restriction, select "Set to unlimited" instead.
6. Fund the balance. Click "Buy usage credits," pick an amount, and click "Continue." Before you confirm, Claude shows the expiration date for that purchase.
7. Optionally, enable auto-reload and set a threshold. Whenever your balance falls below it, more credits are purchased automatically.

Alongside the monthly cap and auto-reload, usage alerts notify you when you are approaching your usage credit limits.

Where you do this matters for one step. The Claude mobile apps let you buy credits and set a spend limit wherever in-app purchases are available, and that includes people who subscribed through the App Store or Play Store. Auto-reload, however, is available only on the web.

After the purchase, you can look up expiration dates again on the Usage page in Settings. Anthropic also emails you before purchased credits expire.